**Q: I run our finance dashboards. Can I put the per-skill spend next to our Cost & Usage API figures, and should the skill rows add up to the total?**

You can compare them, but don't expect them to reconcile fully. In the Claude API's Get Skill Usage response (`GET /v1/organizations/analytics/skills`, Claude Enterprise plan, `read:analytics` scope), `estimated_overage_spend` takes each member's daily metered overage spend, after discounts and before credits, and allocates it across the skills that member used. That is the same cost basis as your organization's spend reporting and the Cost & Usage API, so per-skill figures are directly comparable.

Spend with no skill attribution isn't represented, including any day on which a member invoked no skills. The skill rows therefore sum to at most those totals.